**Keeping two MCP server description formats from drifting apart**

Two formats that describe Model Context Protocol (MCP) servers are owned by two different working groups, and they are meant to stay aligned, with no differences that arise unintentionally. The formats are the Server Card, owned by the Server Card Working Group, and the `server.json` schema for server identity, packages, runtime configuration and capabilities. Reaching that alignment is listed as a success criterion in the charter of the group that owns `server.json`, the MCP Registry Working Group.